Fast mode, the Claude configuration that trades premium pricing for higher output tokens per second, has this data handling record:

| Item | Status |
| --- | --- |
| HIPAA | Eligible |
| Zero data retention (ZDR) | Eligible, with restrictions applying to Covered Models |

A single endpoint is listed as applicable, namely the Messages API endpoint `/v1/messages` called with `speed: "fast"`. The Covered Models restriction is attached to the ZDR entry.